**The response of Test a Telemetry Destination**

Test a Telemetry Destination, in the beta Claude API, sends a test span to a registered OpenTelemetry destination:

```
POST /v1/organizations/telemetry_destinations/{destination_id}/test
```

Its response has status 200 whether or not the destination answered with a 2xx status. The outcome appears in the response's `result`, which has either the type `success` or the type `failure`. In the `failure` case, the reason is given in `error`.